**How Anthropic reaches interested users and tracks shown marketing**

Knowing when a person has been shown marketing content, receiving aggregated reports, and promoting the Services to people who seem likely to want them are all tasks that one cookie category supports on Anthropic websites. The judgment about who may be interested comes from Anthropic, its service providers and its business partners. These cookies are not necessary for the Services to be delivered, and Anthropic labels them Marketing cookies.